Unpacking a compressed project before handing it to an agent is not required. In Claude Managed Agents, a beta feature, the agent can do the extraction itself: it runs bash in the session's sandbox to open the bundle. This is the platform's support for archive files, with `.zip` and `.tar.gz` as examples. The mounted archive is a read-only copy, so the agent reads it but cannot modify the original upload.